# Pre-launch checklist for a Python worker serving memory stores

Work through these items before sending Claude Managed Agents (beta) sessions with memory stores to a self-hosted worker built on the Python SDK.

**1. Environment and directories.** Export `ANTHROPIC_ENVIRONMENT_KEY` and `ANTHROPIC_ENVIRONMENT_ID`. Create the working directory ahead of time, because it must exist when the worker starts. The worker's user also needs a writable `/mnt/memory`.

**2. Construction.** Import the worker class from `anthropic.lib.environments` and authenticate the async client with the environment key. This excerpt belongs inside an async function.

```python
from anthropic import AsyncAnthropic
from anthropic.lib.environments import EnvironmentWorker

async with AsyncAnthropic(auth_token=environment_key) as client:
    worker = EnvironmentWorker(
        client,
        environment_id=environment_id,
        environment_key=environment_key,
        workdir="/workspace",
        memory_sync_interval=10,
        memory_sync_deletions="log_only",
    )
```

Here the worker syncs no more than once per 10 seconds and only logs deletions. Run `worker.run()` as an asyncio task, and cancel the task when `SIGINT` or `SIGTERM` arrives.

**3. Memory support left on.** Confirm that `memory_sync_interval` is not `None`. That value disables memory support and is meant only for workers whose sessions attach no stores. Otherwise a session would run with stores that were never downloaded or synced, while its system prompt still described them.

**4. Secret delivered.** Verify that each work item reaches the worker with its `secret`, which your code must forward if it launches the worker. With memory support enabled, a work item that has no secret fails if its session has stores attached.

**5. Overlapping sessions separated.** List the stores that more than one session may use at once. Each such session needs its own filesystem, since two sessions mounting the same store would both require the same path. The sandbox-per-session pattern gives every session a separate filesystem automatically, and many of these sandboxes can run on one host.